**Filling in the "why" column for seven features**

A product lead at a travel-and-retail group keeps a spreadsheet of seven Claude-powered features. All are marked as tightly restricted, but the column explaining why is empty. Claude Platform classifies offerings as promptable or non-promptable by what end customers can do, and each of its typical non-promptable examples carries one of four reasons:

| Reason | Examples |
| --- | --- |
| Fixed output | Product descriptions, expense categorization |
| Limited instructions | Meeting recap |
| Limited output | Retail shopping assistant, travel search, airline support assistant |
| Limited instructions and output | Fraud check |

The lead can match each feature to its nearest example and check whether the same reason holds. These examples describe typical versions, so a feature that behaves differently is classified by what its own end customers can do.